Claude Platform's span reference is the lookup page for OpenTelemetry spans. For a given span it provides the name, the parents and children that place it relative to other spans, and its attributes. The address is `https://platform.claude.com/docs/en/api/opentelemetry/spans.md`, which falls under the `api/opentelemetry` path of the docs.